`browserExternalPageTools` and `disableBrowserExternalNavigation` reach beyond Claude Code when set in server-managed settings, the configuration that Claude for Teams and Claude for Enterprise Owners manage in the claude.ai console. The Claude desktop app reads these two keys itself. Setting either one therefore also restricts the desktop app's built-in browser in Cowork and in chat.